The built-in `--transform` query of the `ant` CLI extracts fields from a Claude API response. Because the extraction happens inside `ant`, there is no need to add a second program such as `jq` to the command, which is one of the ways the CLI differs from `curl`. Another difference shows up on list endpoints: `ant` handles their pagination automatically.